Naming a Claude Code plugin `mcp-for-claude` draws a milder result than naming it with a `claude-` prefix, which is a reserved-name error. Here `claude` is a whole word, but it falls outside the reserved patterns (certain prefixes, certain exact names, and `official` next to `claude` or `anthropic`). The words `anthropic` and `anthropics` are handled the same way. When you run `claude plugin validate` on such a plugin, it only warns, with the message `Plugin name "<name>" reads as one of Anthropic's own`.